Knowing that something changed is only half of what a Claude Managed Agents webhook receiver needs; the current state lives in the resource, which the thin payload does not include. Once `data.type` has revealed the kind of event, the receiver fetches the affected object by ID. For a session event, that ID comes from `data.session_id`. The general rule is to use the field inside `data` whose name matches the resource, in the way a `vault_credential.refresh_failed` event offers `data.vault_credential_id`. The unnamed `data.id` is deprecated and should not drive the fetch.